**I want a baseline for my own traces. What does the lead's tool sequence look like in the Cookbook's async subagents sample run?**

It follows four stages: spawn, status, collect, kill. In the sample run of the Claude Cookbook recipe "Async multi-agent orchestration" (June 2026, Python SDK, `claude-opus-4-8`), the lead agent first made one `create_subagents` call, which returned `spawned: helper1, helper2, helper3`. It then called `get_status` once, called `wait_for_message` three times to gather the helpers' reports, and ended with a single `kill_subagents` call. The recipe's `print_trace()` function summarized the lead this way:

```
lead: 3×wait_for_message, 1×create_subagents, 1×get_status, 1×kill_subagents
```

That adds up to six tool calls by the lead before it wrote its one-line summary.